`Anthropic::UnionOf[T1, T2]` defines a union type in an Anthropic Ruby SDK structured output model, a subclass of `Anthropic::BaseModel` that describes the JSON shape of Claude's response. A union type lets a field hold either of the listed types, with `T1` and `T2` standing for those types. The SDK maps the union to the JSON Schema keyword `anyOf`.

```ruby
Anthropic::UnionOf[T1, T2]
```